**What status code does a declined request return?**

*Our monitoring counts non-200 responses. Would that show us when Claude turns down a structured outputs request on safety grounds?*

No, those requests would be invisible to that metric. A safety refusal on a Claude structured outputs request isn't an HTTP error. The response has a 200 status code, and the refusal shows up as `stop_reason: "refusal"`, so that field is what your monitoring has to read.

Two consequences follow. You're billed for the tokens that were generated. The output also might not match your schema, because the refusal message takes precedence over schema constraints, so a parser downstream shouldn't receive it. Pass JSON output on for parsing only when `stop_reason` is `end_turn`.